**Can Claude Tag do an @here when the job finishes?**

*I'd like the whole Slack channel pinged once the report is posted. If @here is off limits, @channel or @everyone would do.*

None of the three is available. Claude Tag, which you use by tagging Claude in from Slack, never pings @channel, @here, or @everyone. What it can do is reach a defined set of people through a Slack user group, such as an on-call rotation: ask Claude to notify the group, and it mentions the group so that Slack notifies the members. Use the word "notify" rather than asking it to include the handle, since a plain-text @handle alerts nobody. You can also ask Claude to tag you when the report is up.